Search order, in an eval-driven cost-reduction search for a Claude app, is the fixed sequence in which the steps are worked. It opens with Step 0, the prompt-caching health check. Every position has a reason: running a step later than its place corrupts or wastes the steps run in between. Skipping ahead past Step 0, for example, leaves cost measurements whose accuracy depends on a cache nobody has verified.